One cloud resource is mandatory and one is a choice. Your own bucket can't be skipped, but if you bring no encryption key, the workspace falls back to a key that Anthropic manages. Registration for both happens at platform.claude.com/data-controls/retention, the Claude Console's Data retention page, with the selector at the top set to **Organization**. These are the cloud resource requirements of the beta Enterprise Frontier Safeguards on Claude Models on Google Cloud (Anthropic managed).